**Q: Claude Code with ZDR: inside the BAA or not? And can it run Claude Fable 5?**

It's inside the BAA, but it generally can't run that model. Claude Code with zero data retention (ZDR) is an Eligible Service under a signed Anthropic Business Associate Agreement (BAA), whether you access it through Claude Enterprise or through a first-party (1P) API organization. On Claude Enterprise, ZDR is available for qualified accounts only. Claude Fable 5 is a Covered Model, and Covered Models require 30-day data retention. Claude Code with ZDR enabled therefore can't use them unless Anthropic has expressly authorized it for your organization.